**Q: On my laptop, how do I stop Claude from pulling bank data into chats?**

Switch off Plaid, the connector through which Claude's Personal Finance reads your linked accounts. In Claude on the web or in Claude Desktop:

1. Click "+" in the message box.
2. Click "Connectors."
3. Switch Plaid off.

The same switch turns it back on. Unless you change this setting, Claude reads your linked accounts in chats without asking each time. These steps apply to the web and Claude Desktop; the iOS and Android apps use a different menu. Personal Finance is in beta, available only in the US on Pro, Max, and Ultra plans.